**Activity Feed: limits as a Security posture record**

As a log of Security posture changes, the Compliance API's Activity Feed is incomplete by design of what it records: some changes are not recorded. Two consequences follow. First, an attestation may predate the earliest activity that the feed holds for the same security control. Second, and rarely, a change produces no activity whatsoever. A store built only from the feed can therefore lack events that the Security posture endpoint's current results reflect.